**`iss` validation covers error responses in MCP**

`iss` validation in Model Context Protocol (MCP) authorization, version 2026-07-28, compares the `iss` parameter in an authorization server's response with the `issuer` that the client recorded from validated metadata, without normalizing either value. The check is not limited to successful responses: it applies to error responses as well. If it fails, the MCP client must not act on the error or display it. The rule is part of the OAuth flow for HTTP-based transports.